**I assumed the Microsoft 365 connector in Claude Desktop stops at mail, calendar and files. Is there really no way to let it read Teams conversations?**

There is a way, but an administrator has to turn it on. When the built-in Microsoft 365 connector arrived for third-party (3P) deployments in Claude Desktop v1.12603.1 (2026-06-11), it requested read-only access by default and covered mail, calendar, OneDrive and SharePoint. Administrators could widen that by granting additional read scopes, meaning extra permissions to read more kinds of data, through the scope setting on the managed server entry. Teams channel messages and meeting transcripts were the two examples given. These extra scopes were still read scopes, so they extended what Claude could see in Microsoft 365.